**Worked example: clearing old tool results in a Go application (beta)**

A developer runs a long tool-using conversation with `claude-opus-5-6` through the Anthropic Go SDK and wants old tool results cleared. Context editing, a beta Claude API feature, does this through a list of edits attached to the request.

```go
params := anthropic.BetaMessageNewParams{
    Model:     "claude-opus-5-6",
    MaxTokens: 16000,
    Betas:     []anthropic.AnthropicBeta{"context-management-2025-06-27"},
    ContextManagement: anthropic.BetaContextManagementConfigParam{
        Edits: []anthropic.BetaContextManagementConfigEditUnionParam{
            {OfClearToolUses20250919: &anthropic.BetaClearToolUses20250919EditParam{
                Trigger:      anthropic.BetaClearToolUses20250919EditTriggerUnionParam{OfInputTokens: &anthropic.BetaInputTokensTriggerParam{Value: 30000}},
                Keep:         anthropic.BetaToolUsesKeepParam{Value: 3},
                ClearAtLeast: anthropic.BetaInputTokensClearAtLeastParam{Value: 5000},
            }},
        },
    },
    Messages: []anthropic.BetaMessageParam{ /* ... */ },
}

resp, err := client.Beta.Messages.New(ctx, params)
if err != nil {
    log.Fatal(err)
}
params.Messages = append(params.Messages, resp.ToParam())
```

Reading from the outside in, the request goes to the beta client and uses the beta params struct. `ContextManagement` holds a `BetaContextManagementConfigParam`, and `Edits` is a slice of unions, each choosing one edit type through an `Of...` field.

The beta string is the context-management one. `compact-2026-01-12` belongs to compaction and does not serve this edit.

Inside the edit, 30000, 3 and 5000 are example values. Only `Trigger` is nested twice, because it is a union set here through `OfInputTokens`. `Keep` (`BetaToolUsesKeepParam`) and `ClearAtLeast` (`BetaInputTokensClearAtLeastParam`) are plain structs assigned directly.

The last line adds the reply to the history with `ToParam()`, since no `NewBetaAssistantMessage` helper exists.